`fetchOptions.dispatcher` is where a Node.js application hands its proxy agent to the Anthropic TypeScript SDK. The SDK changes proxy behavior through custom `fetchOptions`, which add runtime-specific proxy options to requests, and `dispatcher` is the Node.js one. Its value is an `undici.ProxyAgent`:

```typescript
import * as undici from "undici";

const client = new Anthropic({
  fetchOptions: {
    dispatcher: new undici.ProxyAgent("http://localhost:8888")
  }
});
```

Use `undici` 7 here. The `ProxyAgent` in `undici` 8 doesn't work with the built-in `fetch` on Node.js 22 and 24.